**`tool_addition` tools can run async**

`tool_addition` is a block that defines a tool partway through a Claude Messages API conversation, as part of mid-conversation tool changes (beta). A custom tool defined this way can have async calls, which report a running result first and deliver late results afterward. Its counterpart, `tool_removal`, withdraws a tool, yet a call to that tool still accepts late results. On a message thread, expect a 404 `thread_not_found` error for running or late results of a tool that `tool_addition` defined.